Suppose Claude needs only to see the screen, click and enter text to finish a desktop task. The developer implements `screenshot`, `left_click` and `type` and skips the rest, and the skipped actions reach the API marked as disabled. Leaving a method out is therefore what turns an action off. This behavior belongs to the computer toolset, the beta class that developers subclass for computer use in Anthropic's TypeScript and Python SDKs (1.12.0 or later for Python).